**Which Claude model has the biggest context window? That's how I was going to choose.**

That criterion produces a 17-way tie. Every current Claude Fable, Mythos, Opus and Sonnet model, plus Claude Haiku 5.5, has a 1M-token context window and a 128K-token max output. The one current model that differs is Claude Haiku 4.5 (`claude-haiku-4-5`), at 200K context and 64K output. The Mythos models in that tie are limited to verified organizations.

Since size rules out at most one current model, compare on feature support instead. The Models API reports it live; in the Python SDK:

```python
m = client.models.retrieve("claude-opus-4-8")
if caps := m.capabilities:
    caps.image_input.supported          # vision
    caps.structured_outputs.supported
```

`capabilities` can be `None`, hence the check.